**Support thread: "The code exchange gave me no refresh token"**

**Developer:** We linked our first customer with Linked billing in the Claude Platform OAuth beta. The code exchange returned an access token and a connection ID, but no refresh token. Do we unlink and start over?

**Reply:** An unlink isn't necessary. Check two conditions. **Offline access** has to be on for your app, and the customer has to have approved `billing:attribution offline_access`. If their approval lacked `offline_access`, have them approve again. The new approval replaces their connection, which is the record tying their Claude organization to one of your user profiles, and you receive a refresh token.

**Developer:** Why does it matter so soon?

**Reply:** The access token is good for 1 hour at most. The refresh token is how you get the next pair, and it lasts up to 1 year counted from the code exchange. Refreshing doesn't move that deadline. Each refresh response reports the lifetimes in seconds, in `expires_in` and `refresh_token_expires_in`.

**Developer:** Which SDK method refreshes?

**Reply:** None, because no SDK covers `auth.claude.com`. POST JSON to `https://auth.claude.com/v1/oauth/token` yourself:

```json
{
  "grant_type": "refresh_token",
  "refresh_token": "<the customer's refresh token>",
  "client_id": "clid_01ABcDeFgHiJkLmNoPqRsTuV",
  "client_assertion_type": "urn:ietf:params:oauth:client-assertion-type:jwt-bearer",
  "client_assertion": "<JWT>"
}
```

Use your own app's `client_id`. The assertion is a JWT that your identity provider issues for the app's **Expected audience**.

**Developer:** When would we really have to link again?

**Reply:** Do it if you lose the refresh token, if you resend a used one more than 30 seconds after its first use (that ends the connection), and ahead of the 1-year expiry. For a leaked token, unlink the customer before you link them again.